`Raw()`, reached as `variant.JSON.Input.Raw()` on an `anthropic.ToolUseBlock`, returns a tool call's input as a raw JSON string in the Claude Go SDK. It is what a manual tool loop unmarshals. The `block.Input` field does not hold parsed arguments: its type is `json.RawMessage`, so the decoding is left to your code.

```go
err := json.Unmarshal([]byte(variant.JSON.Input.Raw()), &in)
```

In this line `variant` comes from a type switch on `block.AsAny()`, and `in` is your own struct with `json` tags.